**Q: I've built agents for a while, and I assume the Code with Claude talk on teaching agents to learn from your team is about writing skills that spell out exactly what the agent should do. Right?**

No, the emphasis is the reverse. The claude.com page for that Code with Claude session lists one of its topics as "Writing skills that teach agents how to think (not what to do)." A skill, in that description, is something written to teach an agent, and what it teaches is a way of thinking rather than a set of actions to carry out. The session covers this alongside treating an agent's instructions as code.